**Telling a timed-out Bash command from one started in the background (TypeScript Agent SDK)**

A `Bash` command can start in the background explicitly, or it can be moved there on hitting its timeout. Background commands carry an ID in the `backgroundTaskId` field of `BashOutput`. The timeout case also reports the limit it hit, measured in milliseconds, on Claude Code v2.1.210 or later. That value is `timedOutAfterMs`, and checking it in TypeScript Agent SDK code identifies commands that timed out into the background.

```typescript
import type { BashOutput } from "@anthropic-ai/claude-agent-sdk/sdk-tools";

function report(out: BashOutput) {
  if (out.timedOutAfterMs !== undefined) {
    console.log(`${out.backgroundTaskId} hit its ${out.timedOutAfterMs} ms timeout`);
  }
}
```